**Bringing an existing telemetry destination under Terraform**

An OpenTelemetry destination that already exists in an Anthropic organization can be brought into Terraform using its destination ID (`tdst_...`). Take this example resource block for the Anthropic Terraform provider, named `example_telemetry_destination`:

```terraform
resource "anthropic_telemetry_destination" "example_telemetry_destination" {
  endpoint_url = "https://gateway.example.com"
  workspaces   = { all = {} }
}
```

The existing destination is attached to that address with the following command, where the real ID replaces the placeholder:

```shell
terraform import anthropic_telemetry_destination.example_telemetry_destination '<destination_id>'
```

That is the `terraform import` syntax supported by the `anthropic_telemetry_destination` resource.